**Q: We use Claude on both AWS and Google Cloud. Can one procedure cover setting up our own encryption keys on each?**

The steps for customer-managed encryption keys (CMEK) differ between the two. On Claude Platform on AWS, you can register and attach keys through the Admin API's external-key endpoints, signed with AWS credentials, or in the Claude Console. No external-key validate endpoint exists there; a key is validated when you attach it to a workspace. On Claude Models on Google Cloud (Anthropic managed), you register, verify and attach keys in the Claude Console, which is also where workspaces are managed. A shared procedure can therefore rely on the Claude Console for both platforms, while an API-driven one fits only the AWS side.